Claude Haiku 4.5 and Claude Opus 4.5 have a single thinking mode in the Claude API: extended thinking, where `budget_tokens` fixes the thinking budget. Adaptive thinking isn't offered on them, so their requests keep the budget, as in this Python SDK call:

```python
response = client.messages.create(
    model="claude-opus-4-5-20251101",
    max_tokens=16000,
    thinking={"type": "enabled", "budget_tokens": 10000},
    messages=[{"role": "user", "content": prompt}],
)
```

The budget comes out only when the application moves to a model that has adaptive thinking, such as Claude Opus 4.6. Claude Opus 4.5 is itself deprecated, with its retirement date and replacement listed in Anthropic's Model deprecations page.